**Fewer dead ends with blocked commands in Claude Code**

A permission rule may permit a program while not permitting it through `xargs`. In `claude -p` and `dontAsk` mode, Claude used to give up in that case, and it now calls the program directly. A related fix concerns commands blocked by auto mode: those joined with `&&` or pipes can be approved for the whole session rather than a single time. Claude Code 2.1.348 brought both improvements.